With the Vapi MCP connector, Claude can test a voice agent before that agent goes live. Vapi is a platform for voice AI agents that make and answer phone calls, and the connector's testing method is simulation. Its Claude marketplace listing names three activities: creating simulations, running them against the user's agent, and reviewing the results.